One workspace is all that a usual sign-in with the `ant` CLI for the Claude API covers. Organization management, for example listing members through the Admin API with `ant organization:users list`, goes further and comes with conditions. Your copy of `ant` must be the latest version, and you need the admin role in order to sign in as an admin. Take care with the result, since it can make changes across the whole organization. The scope behind an admin sign-in is `org:admin`.